**Confirming before destructive CrowdSec operations**

Purging all decisions in CrowdSec is a destructive operation, and so is mutating firewall state. A safety confirmation is enforced ahead of operations like these when Claude works through a particular marketplace plugin, by that plugin's own description in its listing. The plugin is the CrowdSec skill for Claude, an operational skill for running the CrowdSec Security Engine from the terminal.